# Review notes: an agent loop moving to Claude Fable 5.2

**Design under review.** An agent calls the Messages API in a loop. When the history grows long, the client replaces the oldest messages with its own summary and keeps sending the later turns, thinking blocks included. It also inserts system reminders into earlier turns.

**Comment 1: the basic loop is correct.** Each request returns the system prompt, tools, earlier messages and thinking blocks, which are the encrypted records of Claude's reasoning. Claude needs all of these for full conversational context.

**Comment 2: the summary step will fail.** Preserved thinking applies to every API account on Claude Fable 5.2. The API checks that a thinking block is accompanied by the same system prompt, tools and messages that produced it, and returns an error on a mismatch. Swapping old messages for a summary changes what precedes the remaining blocks.

**Comment 3: replace it with Compaction (beta).** Compaction takes the place of client-side compaction, which is likely the most common reason integrations need to change. It can condense older turns, keep the newest turns verbatim and build the summary in the background as the agent keeps working. Confirm availability first if the agent runs on Amazon Bedrock, Google Cloud Vertex AI or Microsoft Foundry.

**Comment 4: the reminders need attention too.** Injected system reminders belong with context compaction and mid-session tool changes as patterns that rewrite earlier turns and may need adjustment.

**Comment 5: expect a side benefit.** Consistent thinking blocks let the API reuse cached prompts more often, which lowers both cost and response time.